Identifying the CTD (cheapest-to-deliver) bond and working out the implied repo rate are the two elements named for the bond futures basis analysis in the LSEG Financial Analytics Plugin, which a user starts with `/analyze-bond-basis`. CTD mechanics, basis calculation, implied repo and delivery options form the domain knowledge of the partner-built plugin's skill on this subject, `bond-futures-basis`.